Effort sweeps on the current model settle most cost and quality questions on the Claude Platform, so a second model is usually unnecessary. A sweep tests the same model across its effort levels. If it reveals a quality gap, price the stronger model alone at low effort next. Only after those two steps is a pairing (an advisor or an orchestrator design) worth considering, and it should be built only if it beats the single model's whole curve of score against spend.